# Troubleshooting: A Copied Claude Code Install Command Misbehaves on Windows

**Applies to:** installing Claude Code on Windows from PowerShell or CMD.

**Reference commands.** Each shell has a command of its own.

PowerShell:

```powershell
irm https://claude.ai/install.ps1 | iex
```

CMD:

```batch
curl -fsSL https://claude.ai/install.cmd -o install.cmd && install.cmd && del install.cmd
```

## Symptom: `A parameter cannot be found that matches parameter name 'fsSL'`

*Cause.* The macOS/Linux installer, which has the form `curl -fsSL ... | bash`, was run in Windows PowerShell. In that shell the name `curl` is an alias for `Invoke-WebRequest`, which does not accept the `-fsSL` flags.

*Fix.* Run the PowerShell command above.

## Symptom: `'bash' is not recognized as the name of a cmdlet`

*Cause.* The installer meant for macOS and Linux was used on a Windows machine.

*Fix.* Switch to the PowerShell command above.

## Symptom: the terminal shows script text and nothing gets installed

*Cause.* Only the download portion of the command ran, without the part that executes the script. This can happen in either shell:

- In PowerShell, `irm https://claude.ai/install.ps1` by itself prints the downloaded script to the terminal.
- In CMD, `curl -fsSL https://claude.ai/install.cmd` with no `-o` option prints the batch script and does not save it.

*Fix.* In PowerShell, add `| iex` so that the script is executed. In CMD, run the complete line, including `-o install.cmd && install.cmd && del install.cmd`.